**Finding an Anthropic federation rule by issuer**

A Terraform configuration can locate an Anthropic federation rule (a rule binding an external OIDC identity to Anthropic) by filtering on the federation issuer that it references. Archived resources are left out by default and are included only when a boolean flag is set to true. These two filters, `issuer_id` and `include_archived`, sit inside the optional `find_one_by` argument of the `anthropic_federation_rule` data source, whose other optional argument is `federation_rule_id`.

```hcl
data "anthropic_federation_rule" "by_issuer" {
  find_one_by = {
    issuer_id        = var.issuer_id
    include_archived = true
  }
}
```